**Why can't a custom header start with `webhook-`?**

That pattern belongs to the signature headers on verdict requests, so a custom header in Claude Enterprise Inference hooks can't collide with it. The same holds for the `X-Anthropic-*` prefix, for headers carrying client addresses like `X-Forwarded-*`, for proxy and cookie headers, and for those that frame the request, including `Host` and `Content-*`. Together these are the reserved names. Outside them, write the name in standard HTTP token characters, choosing `-` where you might have typed `_`.